Significant Risk (SR) and Non-Significant Risk (NSR) are the two Investigational Device Exemption (IDE) classifications under 21 CFR 812 that Anthropic's clinical-trial-protocol skill describes in its Section 10.6 guidance. An SR device is an implant, a life-support device, or one of substantial diagnostic or therapeutic importance. It needs a full IDE: FDA submission with a 30-day review, then institutional review board (IRB) approval, plus investigational labeling, annual FDA reports and safety reports. An NSR device follows an abbreviated IDE, needing only IRB approval with an NSR determination, though FDA may audit.